**Review responsibility for a customer outside Enterprise Frontier Safeguards**

*Our support team got this from a client: "If we never turn on Enterprise Frontier Safeguards, who ends up looking at our requests?" We serve Claude to them through Amazon Bedrock, and I told them it would be us. Was I right?*

That answer needs correcting. When an end customer of a Bedrock platform doesn't use Enterprise Frontier Safeguards (EFS) and their requests are retained, Amazon both stores and reviews those requests. EFS is the feature that keeps retained prompts and responses in customer-controlled storage, and this client doesn't have it. The same arrangement applies to an end customer who leaves EFS or loses approval later: without EFS, Amazon handles storage and review of whatever is retained.